**Q: If I split my task across several prompts, won't the whole thing get slower?**

Yes, and Anthropic says so directly. Splitting a complex task into sequential prompts, where each output feeds the next instruction, is called prompt chaining. The article "Best practices for prompt engineering for 2026," dated November 10, 2025, describes it as trading latency for higher accuracy. Latency increases because the chain needs multiple API calls.

In return, according to the article, chaining "often dramatically improves accuracy and reliability for complex tasks." The reason it gives is that each individual task becomes easier. The claimed benefit is tied to complex tasks and is qualified with "often," so it is not promised for every workload.